Learning which model suits which query took two stages at one website-generation company. In the first, its CEO used Claude's chat interface: "I ran the same basic prompt across models to see what the output looked like," said Vishal Virani, who also worked out when deep thinking mode should be on or off. In the second, the team shifted to the API and built its own evaluation tool for trying permutation combinations of model settings, comparing scored results side by side and checking code quality. Anthropic's case study describes this process at Rocket.